**Q: Our team wrote homegrown middleware around our MCP servers. If interceptors become the standard, will there be any guidance on moving over, or just a bare spec?**

Migration guidance from ad-hoc middleware approaches is part of what the MCP Interceptors Working Group has taken on. Interceptors are a proposed Model Context Protocol (MCP) primitive that validates or transforms context operations such as tool calls. The group's documentation scope, set in its charter of 2026-04-21, consists of specification sections on four topics: authoring interceptors, the deployment models (in-process, sidecar, and remote service), chain configuration, and that migration guidance. These topics describe what the group is responsible for writing; the interceptors proposal, SEP-1763, was in Draft when the charter was issued.